Three of two hundred seasonal planting plans came back unfinished for a farm-advisory startup, while the bulk job that produced them ended normally. The team had been rerunning those three from scratch.

The Claude API's Message Batches API works with Resumable Messages (beta), which fits this case. A single request that enables it, on a supported model such as `claude-opus-5-6`, can pause before Claude finishes its turn. The batch itself doesn't pause, and the turn continues in a later batch.

The team sends the `resumption-2026-10-08` header on each batch and adds `"resumption": {"type": "enabled"}` to each request's `params`. When a batch ends, they check each `succeeded` result for `stop_details.resumption` with `type` `available`, then send its `token` back in a new batch. They repeat that cycle until the turn ends. The SDK's automatic resuming doesn't apply to batches, so they write this loop themselves.